**Endpoint latency limits for Claude connector OAuth**

Claude enforces response-time limits on the OAuth endpoints of a remote MCP server. Discovery, registration, and token endpoints each get up to 10 seconds to respond. Refresh token requests get up to 30 seconds. Once the window passes with no response, Claude counts the flow as failed, and it makes no difference if the server goes on to finish the request later.